**Is 7500 enough for `max_jwt_lifetime_seconds` on AKS?**

*The Claude Console's Connect workload wizard created my Microsoft Entra issuer with 7500. I thought Azure tokens lived for 24 hours, so isn't that too low?*

You're thinking of the managed identity path (VMs, App Service, Functions and similar), where tokens carry up to 24 hours between `iat` and `exp`. Entra Workload Identity on AKS gets its token from a `client_credentials` grant, and such tokens default to a random lifetime of 60 to 90 minutes. The setting `max_jwt_lifetime_seconds` caps the token lifetime that the Anthropic federation issuer accepts, and the **Microsoft Entra** tile sets it to `7500`, a little over 2 hours. That covers the AKS default, unless a tenant token-lifetime policy or Continuous Access Evaluation extends your tokens past it.